A chief financial officer selling a division asks the in-house legal team whether their Claude setup can pick which contracts count as important, get the counterparties' approvals and write the seller's promise in the agreement.

The material-contract-schedule skill in the corporate-legal plugin (anthropics/claude-for-legal) states three limits, and each answers one of these requests. First, it does not decide the materiality definition, because that is in the purchase agreement. Second, it does not obtain consents; it tracks which ones are needed. Third, it does not draft the rep, the representation that Schedule 3.X lists all Material Contracts; it populates the schedule that the rep references. The legal team can tell the CFO that the skill builds the disclosure schedule from diligence findings and keeps an internal record of required consents. Setting the definition, securing the consents and writing the rep all happen outside it.